**I'm scoping Workload Identity Federation for the Claude API and budgeted two sprints for rolling out SPIFFE first, since I took it to be a prerequisite. Is that right?**

SPIFFE, the CNCF standard for issuing identity to workloads, is one supported identity source, and Workload Identity Federation (WIF) does not require it. WIF accepts short-lived identity tokens from your own identity provider, and its other sources include Okta service applications and the projected service account tokens of self-managed Kubernetes clusters. If your workloads already have one of those identities, you can federate it to the Claude API with no SPIFFE rollout. The SPIFFE route fits teams that run SPIRE or another SPIFFE implementation emitting OIDC-compatible JWT-SVIDs, whether on Kubernetes pods, virtual machines or bare-metal hosts.